**Q: How do I enable fast mode on Bedrock or Vertex with self-hosted Claude Managed Agents?**

On `vertex` you can't, because fast mode isn't available with that inference provider.

On `bedrock`, fast mode starts out off. The same default applies to a model gateway whose format is anything other than `anthropic-messages`. If your provider does serve a given model in fast mode, set `fast_supported` to `true` in that model's entry. Agents using the model then request fast mode by setting `speed` (`Speed` in C# and Go) to `"fast"`.

Verify provider support before changing the entry. If the provider doesn't serve the model in fast mode, agents requesting it can be saved, but their turns can fail.